Deleting a conversation on Claude's consumer products, such as Claude Free and Claude Pro, takes effect in two stages. The conversation is removed from the user's conversation history immediately. It is then deleted from Anthropic's back-end systems within 30 days. The instant removal applies to the history the user sees, and the 30-day window applies to the back-end copy.